Remote compute jobs launched from Claude Science sessions, and handoffs from those sessions to a specialized agent, are both reported per member by List User Activity. Claude Enterprise organizations call it at `GET /v1/organizations/analytics/users` with a `read:analytics` API key. Jobs show up as `remote_compute_job_count` and handoffs as `delegation_count`, next to `message_count`, `skills_used_count` and `distinct_session_count`, all inside `science_metrics`. The number of sessions becomes an estimate when a date range is requested (error typically below 2%) and is null on an aggregated row where it cannot be computed.